**Q: What comes back when I embed a couple of strings with Voyage's Python package?**

You get a result object whose `embeddings` attribute holds the vectors. The embeddings guide in Anthropic's Claude Cookbooks demonstrates this with two sample strings and the `voyage-2` model:

```python
import voyageai

vo = voyageai.Client()

texts = ["Sample text 1", "Sample text 2"]

result = vo.embed(texts, model="voyage-2", input_type="document")
print(result.embeddings[0])
print(result.embeddings[1])
```

In this example `result.embeddings` is a list of two embedding vectors, and each vector contains 1024 floating-point numbers. The first printed vector, beginning `[0.02012746, 0.01957859, ...]`, is the embedding for "Sample text 1", and the second, beginning `[0.01429677, 0.03077182, ...]`, belongs to "Sample text 2".